**`requestId` and a `null` return in `canUseTool` (Claude Agent SDK for TypeScript)**

`requestId` is a value in the options passed to `canUseTool`, the permission callback of the Claude Agent SDK for TypeScript. Version 0.3.199 added it for correlating out-of-band permission responses, meaning answers delivered outside the callback's own return value. The same release allowed `canUseTool` to return `null`, which suppresses the control response that the SDK would otherwise send automatically.